**Q: I heard Gamma's users mostly noticed a change in how the presentations sounded after the switch to Claude. Is that true?**

Yes, tone stood out. Anthropic's customer story says that when Gamma, the AI presentation platform, tested Claude 3 Haiku against its previous large language model, users responded particularly well to Claude's voice and tone. They appreciated its more neutral tone and its ability to adapt to different audiences. Co-founder Jon Noronha described the earlier complaint: "People had been frustrated that the tone of all of these presentations sounded the same." He added that the previous model's tone was "very salesy."